A team maintaining a warehouse-logistics backend wants an agent to hunt bugs across a codebase far too big for one context window. Anthropic tested two ways of splitting such a job on Claude Managed Agents, in its internal defect-search benchmark: about 22 million tokens of public Python package source, cut into 201 parts, with 130 planted defects.

In the first design, a single model worked through the parts, one session per part, and each session received the findings gathered so far. In the second, an orchestrator (a lead model that hands out work) called a subagent once for each part. Both designs finished the same way: one additional session, with no subagents, assembled the findings. The team can copy either layout by dividing the repository into parts, giving each part its own session or subagent call, and reserving a last session for merging results.